`store.allow_unencrypted_credentials` (`CMA_STORE__ALLOW_UNENCRYPTED_CREDENTIALS`) controls whether a self-hosted Claude Managed Agents server with `store.backend: postgres` can start without `store.credentials_encryption_key`, the key that encrypts stored credentials. The default is `false`. At `true` and with no key, the server keeps credentials in the database in plain text. Some deployments need the key even so: those whose database has ever had one, those on Docker Compose, those that set `git.allowed_hostnames`, and those that store OAuth credentials without a secret manager.